A backend developer at an insurance brokerage already pulls a list of customer interactions from Zoom and assumes that posting to the same URL will begin a new one. That guess points at the wrong path. In the Zoom Contact Center API, as inventoried in the Zoom plugin's rest-api skill, these interactions are engagements, and starting one uses a singular path while listing them uses a plural one:

```
POST /contact_center/engagement    Startworkitemengagement
GET  /contact_center/engagements   listEngagements
```

The one-letter difference is easy to miss. The start operation's ID, `Startworkitemengagement`, goes with `/contact_center/engagement`, and `listEngagements` goes with `/contact_center/engagements`. The reference lists no POST on the plural path.